**I maintain a shared request builder for remote MCP servers. Do I need a separate code path for servers reached through a tunnel?**

One code path covers both. The Messages API handles a server behind an MCP tunnel (research preview) just as it handles any other remote MCP server. You list it in `mcp_servers`, and the body and `anthropic-beta` header follow the usual format of the MCP connector, the feature that lets Messages API requests use remote MCP servers. A connector beta such as `mcp-client-2025-11-20` is what you send. The single tunnel-specific value is `url`, which points at a hostname under your tunnel domain. The similar-looking `mcp-tunnels-2026-06-22` is a different beta that belongs to the Tunnels API.